# Troubleshooting: a Claude Agent SDK session will not resume on a second machine

**Symptom.** A session ID captured on one machine is passed to `resume` on a CI worker, a new container or a serverless instance, and the earlier conversation is not available there.

**Cause.** Session files, which hold the conversation history, are local to the machine that created them. The ID identifies the session, but the new host also needs the transcript, supplied through a session store or by moving the file.

**Step 1: see what the host has.** Enumerate the sessions on disk with `list_sessions()` in Python or `listSessions()` in TypeScript. To read the messages of a session, use `get_session_messages()` or `getSessionMessages()`. These are the same functions used for custom session pickers, cleanup logic and transcript viewers.

**Step 2: bring the file over.** On the original machine, the transcript is at `~/.claude/projects/<encoded-cwd>/<session-id>.jsonl`. The encoded directory name is the absolute working directory with every non-alphanumeric character replaced by `-`, so `/Users/me/proj` becomes `-Users-me-proj`. Persist that file, then place it inside any directory under `~/.claude/projects/` on the new host. The restore must happen before the `resume` call.

**Step 3: check the bundled CLI version.** Claude Code searches past the current project directory when it looks for a session ID. Before v2.1.223 it looked only in the current project directory and that project's git worktrees. An SDK version that bundles an older CLI keeps this narrower search, so a file restored in an unrelated directory falls outside it.

**If moving files is impractical.** Pass a session store (`session_store` in Python, `sessionStore` in TypeScript), or skip resuming and pass the needed results into a fresh session.